**The fix needs two days. Do members go without the plugin until then?**

*A content scan withheld our organization-owned plugin, which sits in a `manual` marketplace. We manage it through the Claude Plugins API.*

They don't have to. The served version is the one members get, and `served_version_id` controls it. Use it twice:

1. Now, set `served_version_id` to an earlier version whose scan does not withhold the plugin.
2. After the fixed version's scan reads `pass` or `warn`, set `served_version_id` to that version.

Know the tradeoff before step 1: choosing a served version pins the plugin permanently. From then on, storing the fix is not enough to put it in front of members. It is served only when someone chooses it, so give step 2 an owner.